**Client authorization (chatbot) flow in Zoom**

Client authorization, also called the chatbot flow, is the Zoom OAuth flow for Team Chat bots, according to the `zoom-oauth` skill of the partner-built Zoom plugin in Anthropic's knowledge-work-plugins repository. Its pattern resembles basic Server-to-Server (S2S) OAuth, but the grant type differs: the chatbot flow uses `client_credentials`, while S2S uses `account_credentials`. It also relies on chatbot-specific scopes, which the skill covers in `concepts/scopes-architecture.md`.